**When `agentpolicy stop` deletes a sandbox**

`agentpolicy stop` is the kill switch in the openshell-policy reference of anthropics/claude-quickstarts, and it normally halts a covered NVIDIA OpenShell sandbox by stopping it. It makes an exception for a sandbox in which the agent has killed the main process: that sandbox is deleted. The reason, according to the reference's README, is a behaviour of OpenShell 0.1.2, which answers a request to stop such a sandbox with success while leaving it running.